After an update to Claude Desktop 19.56994.0 or later, tool calls in Code sessions can be blocked on a computer that lacks a hook's program. From that version on, Code sessions follow the hooks and restrictions saved as JSON on the **Claude Code** page of the Enterprise Admin Console, even for developers who never signed in from Claude Code. Admins should install the program on all computers running Claude Desktop before developers update, for any saved hook whose `onFailure` is set to `block`.